Two bug reports land on the same day for a ski resort's concierge chat, which runs on Claude. One says the concierge has no recognizable personality. The other says it loses its friendly mountain-guide manner when guests complain about lift queues or ask for snow predictions.

Each report maps to one of two prompting techniques on Claude Platform for keeping Claude in character. The first is the system prompt, the instructions that establish who Claude is: its role and its personality. Writing "You are Tomas, the resort's cheerful mountain concierge" there, with details about him, answers the first report.

The second technique is a list of common scenarios with expected responses, placed in the prompts. It shows how the character handles different situations, such as what Tomas says to a queue complaint. That list answers the second report. The developer adds both, since one defines the character and the other demonstrates it.